**From token claims to rule fields on EKS**

Two claims in an EKS projected token matter for matching: `sub`, here `system:serviceaccount:inference:inference-worker`, and `aud`, set to `https://api.anthropic.com`. To accept that token for the Claude API with the `workspace:developer` scope and a lifetime setting of 3600 seconds, carry the two claims into `subject_prefix` and `audience`, then name the issuer, workspace and target service account. The result is a Workload Identity Federation rule:

```json
{"name": "prod-inference", "issuer_id": "fdis_...",
 "match": {"subject_prefix": "system:serviceaccount:inference:inference-worker",
           "audience": "https://api.anthropic.com"},
 "target": {"type": "service_account", "service_account_id": "svac_..."},
 "workspace_id": "wrkspc_...", "oauth_scope": "workspace:developer",
 "token_lifetime_seconds": 3600}
```